Custom inline Chart.js code is ruled out in an earnings preview generated with the S&P Global plugin's earnings-preview-beta skill. The report template's comments say "MANDATORY: Use the helper functions above. No custom code." and forbid rewriting the helpers. Six are supplied: revenue with earnings per share is drawn by `createRevEpsChart`, margin trends by `createMarginChart`, and revenue growth by `createRevGrowthChart`. The stock price with earnings dates uses `createAnnotatedPriceChart`, performance against competitors uses `createCompPerfChart`, and the price-to-earnings comparison uses `createPEChart`.